Reconstructing the on and off history of the Compliance API in Claude Console starts in the Activity Feed, the record of who did what and when. Each disable and each re-enable produces an entry there that shows the person responsible and the time of the change. Look for activities called `org_compliance_api_settings_updated`.